**I want Claude to grind through a ten-hour migration on a remote server overnight. I assumed SSH tasks are fully independent of my laptop. True?**

Not for a task that long. With a Claude account, Claude Desktop signs Claude Code in on the remote machine of an SSH session, and the task waits or stops when that sign-in expires. When a task needs more than six hours, keep Desktop running and connected, and leave your computer awake and online with the lid open, so that Desktop can renew the sign-in. Also check how you log in. The remote machine and any jump host should use a login that doesn't ask for a password, passphrase, or code, so that Desktop can reconnect after a network loss.